**I figured the text below the frontmatter is always a system prompt. So what does it do in a memory store's Markdown file?**

It is a system prompt only for agents. When `ant apply` (CLI 1.30.0 or later) reads a Markdown resource file, the frontmatter is the request body and the prose fills that kind's text field in the Claude API:

- For an agent, the prose becomes `system`.
- For an environment or a memory store, it becomes `description`.
- For a deployment, it becomes the first message of each session.

In your memory store file, then, the paragraph ends up as the store's `description`. Vaults have no text field at all, and `ant apply` refuses a vault Markdown file that contains prose.